Running Claude Managed Agents sessions in a self-hosted sandbox (beta) on Claude Models on Google Cloud (Anthropic managed) means writing the worker yourself. Your worker makes direct calls to the Environments Work endpoints, and it needs the roles and permissions listed under "IAM permissions for environments". The custom implementation is necessary because this platform isn't supported by the ready-made self-hosted workers included with the Python, TypeScript, and Go SDKs and the `ant` CLI.